Browsing a Claude for Legal plugin folder for the first time, a developer at a law firm sees instructions in two places and cannot tell which file governs what. The contributing guide in Anthropic's anthropics/claude-for-legal repository explains that every plugin ships with two layers of instruction:

```
<plugin>/skills/<skill>/SKILL.md
<plugin>/CLAUDE.md
```

The first file, `SKILL.md`, belongs to a single skill. It says what that specific skill does, step by step, and the guide calls it the narrow, task-specific scaffold. The second file, `CLAUDE.md`, sits at the plugin level and holds the shared guardrails and the practice profile; the guide calls it the wide, plugin-level safety net. If she wants to see how one task proceeds, she opens that skill's `SKILL.md`. For the protections that apply across the plugin, she reads `CLAUDE.md`.